**Q: Am I right that a command in my Claude Code plugin can write the settings file itself, so users don't have to make it by hand?**

Yes. The plugin-settings skill, in the plugin-dev plugin of anthropics/claude-plugins-official, shows a setup command that does this in five steps:

1. Ask the user for configuration preferences.
2. Create `.claude/my-plugin.local.md` with YAML frontmatter, the structured fields between `---` markers.
3. Set appropriate values based on the user's input.
4. Inform the user that the settings are saved.
5. Remind the user to restart Claude Code so that hooks recognize the changes.

The final reminder follows from another rule in the skill: settings changes require a Claude Code restart.